**The initial request in programmatic tool calling**

Programmatic tool calling, the Claude API feature in which Claude's code calls your tools inside a code execution container, starts from a request with three parts. The `tools` list contains the `code_execution` tool at version `code_execution_20260120` or later. Each tool meant to be called from code carries `allowed_callers: ["code_execution_20260120"]`. The `messages` list holds the user message. With the Python SDK:

```python
client = anthropic.Anthropic()

response = client.messages.create(
    model="claude-opus-5-6",
    max_tokens=4096,
    messages=[
        {
            "role": "user",
            "content": "Query customer purchase history from the last quarter and identify our top 5 customers by revenue",
        }
    ],
    tools=[
        {"type": "code_execution_20260120", "name": "code_execution"},
        {
            "name": "query_database",
            "description": "Execute a SQL query against the sales database. Returns a list of rows as JSON objects.",
            "input_schema": {
                "type": "object",
                "properties": {
                    "sql": {"type": "string", "description": "SQL query to execute"}
                },
                "required": ["sql"],
            },
            "allowed_callers": ["code_execution_20260120"],
        },
    ],
)
```